It is a mistake to assume that a `.claude/settings.json` in a parent directory carries down to a Claude Code session the way a parent CLAUDE.md does, because project settings are not inherited like that. Which project settings apply depends on where the session starts. So do the CLAUDE.md files loaded at startup and the files Claude can read and edit with no further permission grant. All three follow from the directory in which you launch `claude`.